**Everyone has the mandatory plugin except the early testers**

You set an organization-owned Claude Enterprise plugin to `required` across the organization, yet members of the Pilot group still see it only as installable on request. Their group holds `available`, and for its members that value takes the place of the organization-wide one. A complete rollout through the Plugins API has two steps in order: set the value for the whole organization, then delete what the group holds. The leftover item is the group's installation setting.